**I assumed the MCP tunnel Helm chart locks down the pod's traffic in both directions out of the box. Is that right?**

Only the inbound direction. The Anthropic Helm chart for Claude Platform MCP tunnels (research preview) blocks ingress to the proxy pod by default, through `networkPolicy.ingress.enabled: true`. Limiting outbound traffic is an extra step that you opt into.

Set `networkPolicy.egress.enabled: true`, then fill `networkPolicy.egress.mcpServers` with pod label selectors or CIDR ranges that include your upstream MCP servers, meaning the servers the tunnel routes to. The cloudflared container's outbound connection to the tunnel edge doesn't belong in that list. It has its own allowance, `networkPolicy.egress.cloudflaredEgressCIDRs`.